**I usually paste the full traces URL into OTel configs. For a Claude API telemetry destination, should `endpoint_url` be `https://gateway.example.com/otlp/v1/traces`?**

Leave off `/v1/traces`. When you create a destination with `POST /v1/organizations/telemetry_destinations`, `endpoint_url` is the base URL of the collector's OTLP/HTTP endpoint, and the Claude API appends the per-signal path `/v1/traces` itself on delivery. A path prefix such as `/otlp` is allowed, so for your collector the body would be:

```json
{
  "endpoint_url": "https://gateway.example.com/otlp",
  "workspaces": { "type": "all" }
}
```

Traces then go to `https://gateway.example.com/otlp/v1/traces`. The exception is a collector that takes traces on a path other than `/v1/traces`. In that case, keep the base URL in `endpoint_url` and also set `traces.endpoint_url` to the full traces URL.